A vendor of veterinary-clinic scheduling software deploys its `claude-sonnet-5-5` assistant wherever each customer already buys cloud services: some on Microsoft, some on Google, some on Amazon. The team wants long chats summarized without losing the reasoning in the latest exchanges, and asks whether every deployment can do that.

The fit is compaction with preserved thinking. The API writes a summary of older messages, and the thinking blocks in turns kept after it can stay valid under the model's prefix check against the original conversation. The feature is in beta and uses the beta header `compact-2026-09-04`. It is offered on five platforms, in beta on each:

- Claude API
- Amazon Bedrock
- Claude Platform on AWS
- Claude Models on Google Cloud (Google managed)
- Microsoft Foundry

All three customer groups are covered, at the same beta status.